One attempt per task, 210 tasks and a single date, August 2, 2026, describe the knowledge-work run that Anthropic reports in its cost-and-intelligence guide for Claude Platform. By contrast, the 200-problem WideSearch test in the same guide ran each configuration 3 times. The 210 tasks came from the released gold set of GDPval, OpenAI's rubric-graded benchmark of knowledge-work deliverables.